Marcus maintains an MCP (Model Context Protocol) server for his veterinary clinic chain's handbook documents. Colleagues have sent him a pile of instructions to add for Claude, including a birthday-poem generator and several half-finished drafts that nobody has tried.

These would become MCP prompts, the reusable sets of user and assistant messages that clients invoke from a server. Three criteria apply: prompts should be high-quality, well-tested, and relevant to the purpose of the MCP server that defines them. The poem generator fails on relevance, since the server exists for handbook documents. The untried drafts need testing and polish before they qualify. A prompt that rewrites a handbook document in Markdown, tested on real examples, meets all three, and it suits the role of prompts as pre-built workflows combining the server's tools and resources.